**Hi! Two Azure examples floating around our wiki disagree: one Anthropic federation rule has a plain GUID as `audience`, the other has an `api://` URI. Which one's the typo?**

Possibly neither, because the right value depends on the Microsoft Entra token version. A federation rule lists the claims a token must carry to be exchanged for a Claude API access token, and its `audience` must equal the token's `aud` exactly.

In a v2.0 token, `aud` is the client ID of the audience app registration, which is the plain `<APP_ID>` GUID. In a v1.0 token, `aud` is the identifier URI passed as `resource`, for example `api://<APP_ID>`. Decode a token from your own workload and paste its `aud` value into the rule. Any difference between the two makes the exchange fail.